Dana manages a county records office and has just been told that she is the primary owner of a new Claude organization. She assumed her staff could start right away, but they can't yet, and she wants to know whose job the remaining work is.

In Claude for Government, a tenant administrator creates the organization and names its primary owner. Creating the organization doesn't finish the job: a few items still need to be in place before the team can use Claude. The organization setup wizard is the tool for those items, and it is meant for organization owners like Dana, whether they are setting up a newly created organization or returning to finish setup later. She opens it by clicking **Resume setup** in the banner in the organization admin portal.